# Design note: what a passing Test setup proves for a self-built EFS bucket

**Context.** We are creating Amazon S3 customer-owned storage for Enterprise Frontier Safeguards (EFS), a Claude Platform beta that writes Sealed Safety Data to a bucket in our cloud account. We use our own tooling, so we create the bucket, KMS key and IAM roles individually.

**Reference.** The CloudFormation template serves as our specification. It comes from the **Create in AWS** step of the Claude Console's **Connect storage** dialog: choosing **CloudFormation** downloads it, and choosing **Your own tooling** shows the external ID and role ARNs, which we record. Every setting is reproduced. Each `${…}` placeholder gets our value, and the partition is `aws`.

**The gap.** The dialog's **Test setup** validates only parts of a setup against the template. Three areas fall outside it:

- The S3 Inventory configurations.
- The bucket policy, apart from the two statements that refuse roles belonging to other setups.
- The KMS key's policy and settings, rotation among them. The test establishes only that Anthropic can use the key through Amazon S3.

**Decision.** We compare those three areas with the template ourselves. For the key, the checklist is:

1. It is single-region and symmetric.
2. Rotation is on.
3. It lives in the same AWS account and region as the bucket.
4. Its policy is the template's, which lets our account administer the key.
5. That policy permits Amazon S3 to call `kms:GenerateDataKey` for this account and this bucket.

The last item exists so that S3 Inventory can deliver its daily reports. Neither that policy nor the inventory configurations are tested, so a passing result says nothing about them.